**Q:** Hi all, newbie question. My Go request gives Claude both web search and code execution, which run on Anthropic's side. I can't tell from my logs which one got used or what was passed to it. Is that visible anywhere?

**A:** It's in the response. A call to a server-executed tool shows up in `response.Content` as an `anthropic.ServerToolUseBlock`. With the Anthropic Go SDK you loop over the blocks, type-switch on `block.AsAny()`, and add a case for that type. `b.Name` is the tool that was invoked, and `b.JSON.Input.Raw()` gives you its input as a raw JSON string.

```go
for _, block := range response.Content {
    switch b := block.AsAny().(type) {
    case anthropic.ServerToolUseBlock:
        fmt.Println("tool:", b.Name, "input:", b.JSON.Input.Raw())
    }
}
```

The result blocks for code execution go in further cases of that same switch.